**HTTP 400 from Create Plugin: the `cmek_key_` codes**

An HTTP 400 response to `POST /v1/organizations/plugins`, the Create Plugin request in the Claude Enterprise Plugins API, can have several causes. Reading `error.details.error_code` in the body separates them. Besides `unsupported_charset`, the endpoint-specific 400 codes are `cmek_key_disabled` and `cmek_key_network_blocked`, so code that branches on status 400 should be ready for both of those values. This API is closed to Claude Platform (Claude Console) organizations and to any organization that has HIPAA readiness enabled.